**Q: I remember the Claude connectors directory arriving in July 2025, and I assumed that Anthropic wrote all the featured integrations in-house. Is that right?**

No. The new connectors that Anthropic featured alongside the directory launch on July 14, 2025 were built by its partners. A connector links Claude to an outside app or service, and the featured ones came in two groups. One group reached remote services, with Notion, Canva, and Stripe as the named examples. The other group reached local desktop applications, and there Anthropic named Figma, Socket, and Prisma. Those six names were given as examples of each group.